Tiered model access, control over which connectors each person can use, and boundaries the company sets itself are the Anthropic controls that help one healthcare company square speed with its regulators. Its CEO also rates the spend and usage transparency the best it has seen in the market, praises Claude Security as excellent, and credits Anthropic with understanding regulated industries. These are the views of Dan Galperin of League, where he says security comes first in every decision.